**Questions and answers on the Zoom plugin's "General Skill 5-Minute Preflight Runbook"**

*Where is this runbook, and when is it used?*
It is the file `skills/general/RUNBOOK.md` in the Zoom plugin for Claude, found under the partner-built folder of Anthropic's knowledge-work-plugins repository on GitHub. Its place in a workflow is ahead of deep debugging and ahead of troubleshooting integrations that involve more than one Zoom product.

*Does the skill require it?*
No. The skill's entrypoint is `SKILL.md`. The runbook describes itself as an operational convention, recommended but not a required skill file.

*May a client application hold the integration's credentials?*
The runbook says to keep credential storage server-side. Clients should be given only short-lived tokens.

*Where should environment variable names be documented?*
In one place. The runbook asks that `.env` key references be kept centralized in the environment variable reference docs.

*Are webhooks good enough for receiving Zoom events?*
That depends on latency. Webhooks are acceptable unless the integration needs the lowest-latency events, in which case the runbook says to use websockets.

*What has to happen after a skill is renamed or moved?*
Any route links left stale by the change should be removed.

*How often do compatibility notes need attention?*
The runbook ties them to Zoom's updates: they should be refreshed after each major SDK/API update cycle.